Rounding, trigonometry and square roots were all out of reach for the agent in one sample tool evaluation: `round()`, `int()`, `floor()`, `sin()`, `cos()` and `sqrt()` were unavailable, as was the `math` module. Its written feedback proposed implementing those common mathematical functions and said that a math library like Python's `math` module would make the tool much more useful for scientific calculations. The tool was the demonstration `calculator` in the Claude Cookbook's Python notebook "Tool evaluation", published September 10, 2025, which sets the model to `claude-sonnet-4-6`.